**Eight employees, one API response**

An agent that needs expense records for a whole team does not have to request them one response at a time. The Claude Cookbook showed this on November 24, 2025 with a mock expense API and `claude-sonnet-4-6`: eight engineers, with IDs ENG001 to ENG008, each needed a `get_expenses` lookup, and all eight requests appeared as separate `tool_use` blocks in the run's second response. The Claude API feature behind this batching is programmatic tool calling (PTC), in which code that Claude writes calls the tools from the code execution environment. A Python client using PTC should expect several tool calls per response.